No error marks the moment when a conversation returns from Claude Fable 5.2 to Claude Fable 5.1, yet reasoning is lost there. The Claude API removes the reasoning that the newer model contributed, and the request goes ahead. The opposite move, from Claude Fable 5.1 to Claude Fable 5.2, preserves the reasoning. The cause of this asymmetry is that Claude Fable 5.1 is unable to read Claude Fable 5.2's thinking blocks.